Ravi writes the internal handbook for his company's developers, and he is adding an entry on a plugin that gives coding agents context from across the organization. He needs the exact names of the tools it offers so that colleagues will recognize them. The plugin is Unblocked, and its Claude marketplace listing shows two tools:

```
context_research
context_get_urls
```

Both names are lowercase, use underscores and begin with `context_`. The prefix matches how Unblocked describes itself, as the context layer for agentic software development. Ravi's entry can record that the Unblocked plugin lists these two tools, `context_research` and `context_get_urls`, and that Unblocked works over MCP with Claude Code, Cursor, Windsurf, GitHub Copilot and Codex.